A student contributing to anthropic-sdk-typescript writes a `catch` block that pulls out a message, checks whether the user cancelled the request, and prints a line for debugging. The repository's CLAUDE.md has a rule for each of the three steps.

To format a caught value, use `castToError` or this expression, and don't write `(e as Error).message`:

```ts
e instanceof Error ? e.message : String(e)
```

To detect an abort, meaning a cancelled operation, call `isAbortError(err)` from `src/internal/errors.ts`. An `instanceof` check is not the accepted way.

To log, go through the client's logger, obtained with `loggerFor(client)`, and not through `console`. The same file also states that library code never prints to stdout.

She replaces her cast with `castToError`, her `instanceof` check for cancellation with `isAbortError(err)`, and her `console` call with the client's logger.